"From Claude Code to an AI-native SDLC", an on-demand Anthropic webinar, lists among its lessons a way of assessing the software development lifecycle (SDLC). Viewers learn how to rate each stage of their lifecycle separately, without chasing a single maturity score for the whole. The lesson belongs to the path that Anthropic's Applied AI team follows with enterprise engineering organizations as they move from first use of Claude Code to an AI-native process.